**Where plate reader values land in ASM**

Converting plate reader output to the Allotrope Simple Model (ASM) means finding the instrument field behind each ASM field. `container_identifier` is filled from Plate ID and `location_identifier` from Well. The two readings, `absorbance` and `fluorescence`, come from Absorbance/OD and Fluorescence. Sample Type supplies `sample_role_type`. This mapping, derived from Benchling's allotropy library, appears in the field classification guide of the instrument-data-to-allotrope skill in the Bio-Research plugin (anthropics/knowledge-work-plugins), which sends readers to the instrument's allotropy parser code for authoritative mappings.